**Q: The TLS private key for our MCP tunnel got pasted somewhere it shouldn't have been. Should I start by reading logs to see whether anyone used it?**

Logs come later. When the tunnel token, TLS keys or proxy host of an MCP tunnel on Claude Platform (research preview) may be compromised, stop the tunnel stack before anything else.

On Helm:

```bash
helm uninstall mcp-tunnel -n mcp-tunnel
```

On Docker Compose:

```bash
docker compose down --timeout 0
```

The `--timeout 0` flag belongs to the breach procedure. A routine Compose teardown, with no compromise suspected, uses plain `docker compose down`. Log review is the last step of the breach response, done before a replacement tunnel goes online.